Plugins are one of the five components of an @Claude identity profile, the named and reusable policy bundle described in the `config-guide` skill of the `claude-tag-troubleshoot` plugin. A plugin attached to a profile loads in every session that the profile applies to. @Claude responds when tagged in a connected chat surface and runs on remote Claude Code sessions, so those are the sessions in which an attached plugin loads.